**Q: Is there any reporting for Code Review for Claude Code? What metrics does it include?**

Yes. The Code Review analytics dashboard at https://claude.ai/analytics/code-review shows activity across your organization for Code Review for Claude Code, which reviews GitHub pull requests on Team and Enterprise plans. It has four parts:

- **PRs reviewed** is the daily count of pull requests reviewed over the selected time range.
- **Cost weekly** is the weekly spend on Code Review.
- **Feedback** is the count of review comments that were auto-resolved because someone addressed the issue.
- **Repository breakdown** gives per-repo counts of PRs reviewed and comments resolved.

The average cost per review for each repository appears in the repositories table in admin settings.